**Q: How do I tell who signed off on a spend increase? Some of my rows have no name or email, so I've been labelling those as deleted users.**

Read `resolved_by` on the spend limit increase request in the Claude API's beta organization endpoints. It shows who approved or denied the request, and it has two variants: a user within the organization, or a scoped Admin API key acting on behalf of the organization. The field itself can also be `null`.

Your labelling needs a fix. For a user, `name` and `email_address` are null when the underlying account is unavailable or has been deleted, so a missing name does not prove deletion. Check the `deleted` field instead, which is true only for deleted accounts.